Three lines of async code written for the `anthropic` Python SDK 0.x make a compact upgrade exercise:

```python
raw = await client.messages.with_raw_response.create(...)
print(raw.headers["request-id"], raw.text)
message = raw.parse()
```

Line one is already correct for 1.x. Lines two and three read the response body, which is asynchronous on the object returned in 1.x, so they become:

```python
print(raw.headers["request-id"], await raw.text())
message = await raw.parse()
```

The header lookup stays a plain attribute access. The returned object is an `AsyncAPIResponse` in 1.x, where 0.x gave a `LegacyAPIResponse`.